**The stop reason reveals a truncated tool input**

The stop reason on a Claude API response says why generation ended, and an application that streams tool calls should check it. A response can stop at `max_tokens` while a tool parameter is only partly written, which leaves the accumulated input incomplete. For example, a `make_file` call could end in the middle of its `lines_of_text` array. When that happens the application has a decision to make: retry the request with a higher `max_tokens`, or repair the partial input that it already collected.